Traces and error monitoring for a car-rental chatbot come from OpenTelemetry and Sentry, and its unit tests fake network replies with `respx`. Before upgrading the Claude client library, the on-call engineer asks what these tools will need.

All three work by patching `httpx`. The `anthropic` Python SDK 1.x no longer sends its traffic through `httpx`; its HTTP layer is the fork `httpx2`. Tools that patch `httpx` therefore have to be covered by the alias call, which goes at the top of an application entry point:

```python
import httpx2
httpx2.alias_httpx()
```

The requirement holds for `respx`, `pytest-httpx`, `vcrpy`, OpenTelemetry and Sentry. Because the chatbot now imports `httpx2` itself, its manifest should also declare `httpx2>=2.0`. Running the test suite afterwards is a good check, provided it runs without credentials.